Much of a furniture wholesaler's money is tied up in warehouse stock, and its owner wonders whether the business can cover near-term bills with and without counting that stock. The 3-statement-model skill in Anthropic's anthropics/financial-services repository defines two liquidity ratios that match those two views.

The Current Ratio is Current Assets / Current Liabilities, and it measures short-term liquidity. The Quick Ratio is (Current Assets - Inventory) / Current Liabilities, and it measures immediate liquidity. The only difference is that the Quick Ratio subtracts inventory from the numerator, so it leaves the warehouse stock out.

These ratios are part of the skill's credit metrics, which Claude calculates on the Balance Sheet tab only if the user prompts for them or the template explicitly requires them.